Two colleagues at a wedding-planning software company are comparing notes. One looks after the firm's Claude Enterprise setup, and the other is building a vendor-lookup agent on Claude Platform. Both want Claude to reach an in-house MCP server, and they wonder whether one set of instructions and credentials covers them both.

It does not. For the agent developer, the fit is MCP tunnels on Claude Platform, a feature in research preview. She requests access at https://claude.com/form/mcp-tunnels before she can try it. Her calls to the Tunnels API use a token obtained through Workload Identity Federation, along with the Claude Platform headers.

Her colleague follows the separate documentation for MCP tunnels in Claude Enterprise. A tunnel there has its own tunnel credentials, and the Claude Platform token and headers are not the ones it uses.